The `allow_package_managers` flag does two things in a Claude Managed Agents environment whose network policy is `limited` (deny by default). It opens PyPI, npm and similar registries, and it is the precondition for using `packages`. Its default is `false`. If `packages` is used while the flag is off, the request fails with a 400, and an `allowed_hosts` entry for the registry does not change that outcome.

```json
{ "networking": { "type": "limited", "allow_package_managers": true } }
```